Although the working directory for hill-climbing a Claude-powered app on an eval can be placed anywhere in a repo, the names inside the default layout are fixed. Files like `change.md` or `results.jsonl`, and fields like `train_ids`, follow an exact naming contract. The reason is the tool that consumes them: the tree at `.claude/hillclimb/<flow>/` is read directly by the hillclimb report generator.